The Anthropic SDK's default API version, in its latest release, is `2026-10-21`, and the SDK sends it through Amazon Bedrock as well. On Bedrock's `bedrock-runtime` endpoint (the `InvokeModel` and `Converse` APIs), Claude models numbered 4.6 or lower don't support this version, so a request that carries it can come back with a 400 error. Developers who call those models through the SDK should keep the SDK version they run today. They should also pin that version at the point of installation so that no later install upgrades it.